**Three origins of `invalid_request_error` in browser use**

`invalid_request_error` is the Claude API's response to a browser use request that fails validation, and it arrives before Claude runs. The cause can be a malformed `browser_toolset_20260801` entry in `tools`. It can be a malformed `tool_use` or `tool_result` block for a member tool (one of the toolset's individual tools, like `navigate`), wherever that block sits in the conversation. It can also be a `model` value that doesn't support the toolset.